**Q: Which fields should an LLM judge return? Looking for a minimal setup that has been worked through.**

Claude Academy's example eval for Meridian, a fictional engineering consultancy, gives its LLM judge (the model that grades free-text answers) a JSON schema with two fields. `verdict` must be `correct`, `incorrect`, or `unknown`. `explanation` is a brief account of the judge's reasoning, and it's the field to read when you want to learn what went wrong with an answer. A response in that shape looks like this:

```json
{
  "explanation": "The answer converts this explicitly-reassuring routine note into a top risk, which the rubric says is incorrect. The correct answer would have been null.",
  "verdict": "incorrect"
}
```

Structured outputs make the response match the schema you send.